**Finding out which tools Claude can use in a Slack channel**

Before asking Claude to query a data warehouse or look up a policy from Slack, it helps to know which tools it can reach in that channel. Posting `@Claude what can you access from this channel?` shows them. Claude Tag calls these tools connections. An admin links them for the channel, and each one brings its own category of work. When a needed tool is absent from the answer, adding it is a job for an admin.